**`Anthropic::RateLimitError` is the wrong name in Ruby**

`Anthropic::RateLimitError` omits a required segment. The Anthropic Ruby SDK keeps its Claude API exceptions in a dedicated errors namespace, so the class for HTTP 429 is `Anthropic::Errors::RateLimitError`. PHP has a dedicated namespace too, where the same status is `Anthropic\Core\Exceptions\RateLimitException`, and the Java SDK places its exception classes in the package `com.anthropic.errors`.

```ruby
begin
  # Claude API call
rescue Anthropic::Errors::RateLimitError
  # 429: back off and retry, unless it is a spend-cap 429
end
```